Zero is not an allowed count when telling the Claude API how many recent assistant turns should retain thinking blocks: the number must be greater than 0. A count goes in as `{"type": "thinking_turns", "value": N}`, while a developer who wants nothing removed supplies `"all"` instead. Both values are given to the `keep` option of `clear_thinking_20251015`, the thinking block clearing strategy of context editing, a beta enabled by `context-management-2025-06-27`.